**Letting Claude judge whether a calendar function fits the request**

An app that can book meetings describes that ability to the Claude API in words and lets Claude weigh it against what the user asked. In Anthropic's example with `claude-opus-5-6`, the wording is "Create a calendar event with attendees and optional recurrence." Claude determines whether to call the tool from the request and that text. The sentence goes under `description`, next to `"name": "create_calendar_event"` and an `input_schema` that defines the arguments in JSON Schema. This three-key object is one entry of the list sent in the Messages API's `tools` parameter, written `tools=tools` in the Python SDK.